A data analyst at a logistics firm is building a table of her organization's Claude conversations and wants the rows to run from oldest to newest. Before writing her own sorting step, she checks what order the results arrive in.

The List chats endpoint of Anthropic's Compliance API already answers that:

```
GET /v1/compliance/apps/chats
```

It returns chat metadata and offers filtering capabilities meant for targeted compliance review. Results come back in chronological order, time ascending, according to the `order_by` key. When two chats share the same value for that key, their id decides which comes first. So the analyst's table starts with the earliest chat, and chats that tie on time still land in a defined sequence.